A third-grade teacher always has a few children done ten minutes early, and she wants something worthwhile for them that she doesn't have to photocopy separately.

The `k12-lesson-differentiation` skill in anthropics/k12-teacher-skills handles this with an anchor activity, a standard-aligned task for early finishers. In the math teacher plan, the Anchor Activity part pulls this block:

```markdown
from_shared: anchor_activity
```

That block is the same student-facing task printed on every worksheet, under "If you finish early", for Below, At and Above alike. So the wording she reads in her plan matches what her students see.

The plan adds one teacher-only line. It tells her when to deploy the task and why the task requires mathematical reasoning, which gives her a cue for timing and a reason it is more than filler.